Devon teaches writing and is testing a tutoring tool. He asks Claude to judge the tool's answers against his criteria, and he wants two things from each reply: reasoning he can read when a verdict surprises him, and a one-word result his script can count.

The grader prompt in the Claude Cookbook recipe "Building evals" (March 3, 2024) asks for both, in a fixed order and in separate tags. After presenting the answer and the rubric (the criteria for correctness), it ends with this instruction:

```text
First, think through whether the answer is correct or incorrect based on the rubric inside <thinking></thinking> tags. Then, output either 'correct' if the answer is correct or 'incorrect' if the answer is incorrect inside <correctness></correctness> tags.
```

The reasoning comes first, inside `<thinking>`. The label follows inside `<correctness>` and is limited to 'correct' or 'incorrect', so Devon's script reads that tag alone.